The `display` field on `ThinkingConfig` in the Claude Agent SDK controls whether your application receives the text of `thinking` blocks. Those blocks are what extended thinking produces in the output. `ThinkingConfig` and its `display` field exist in both the Python SDK and the TypeScript SDK. The `effort` option handles a different question: it trades latency and token cost for reasoning depth within each response.